Following one client tool round trip on the Claude API shows where extra tokens appear. The first request describes each tool by name, description and schema, and that text is the `tools` parameter. Claude's reply contains a structured call, the `tool_use` content block, which counts in a response and also counts when it is part of a request. After the application runs the call, it sends the outcome back in a `tool_result` content block, which adds tokens on the request side.